**Project instructions and the environment: where to fix a setup gap**

Project instructions and the environment are the two places to repair a Claude Code project whose threads guessed or stalled. Threads are the sessions Claude starts for each task, and every new one begins with the project's instructions, while a cloud thread runs in a cloud environment. Make the fix once, in whichever of the two holds the gap. Next, send a single thread. Only after that should you resend the remaining work, and it goes out as new threads. Projects are a public beta on Pro, Max, Ultra, Team, and Enterprise plans.